The "Full-Year Note" in the Q2 FY2023 report of the Claude Cookbook recipe "Using Haiku as a sub-agent" records the scope limits of the PDF that Claude Haiku 5.5 read. In the sample output, the extraction sub-agent stated three things about Apple's document: it contained only quarterly and six-month year-to-date data, it was not a full-year 10-K, and Q4 FY2023 figures were not available in it. The note sits under the report's Document Identification heading.